# A handover conversation about Claude project tag automation

Priya is handing Tomás a script that manages project tags through the Claude Admin API, a beta feature that uses the header `ce-project-tags-2026-10-09`.

**Tomás:** I can't edit most of these projects in claude.ai. Will the script fail on them?

**Priya:** Your own access doesn't matter. In claude.ai, setting a project's tags takes edit access to it. An Admin API key with the project tag scopes reads and sets tags across the whole organization, private projects too. The exception is projects that return a `404` error.

**Tomás:** Our key has just `write:project_tags`. So it can't see existing tags?

**Priya:** It can. Any request that sets or removes tags comes back with every tag on that project.

**Tomás:** What could I break with it?

**Priya:** Required tag keys, meaning the ones our organization requires on newly created projects. Someone in claude.ai may change such a value but can't clear it. The Admin API key can remove it, and the API won't tell you which keys are required, so ask an owner before you add removals.

**Tomás:** Can the script mark a key as required, or create one?

**Priya:** Neither. The Admin API creates no tag keys and no projects. Making a key required on new projects is an organization owner's job at https://claude.ai/admin-settings/tags. The same goes for archiving or restoring a key or a listed value, switching between **Predefined values only** and **Any value**, and allowing a key on chats and sessions or requiring it on new ones.